Avoiding duplicate coverage in TRES Finance depends on knowing which rollup rules are live. Only Active and Pending rules count: any combination of account, asset key and direction that one of them covers should get no new proposal. A Disabled rule is a superseded version, so it provides no live coverage and is disregarded. Rule names carry information too, because they reveal how the organization names its rules. These instructions for Claude come from tres-rollup-rules, the skill in the TRES Finance plugin for Claude Code that proposes rules merging repetitive sub-transactions into one entry per interval.